**Design note: controls around prices and payment in Claude for commerce**

Claude for commerce, an open-source blueprint, has a merchant agent for store operators and a shopping agent for customers. Each handles money-related steps under its own controls.

**Changing what things cost.** The merchant agent recommends price changes and promotions inside the store's *guardrails*, which are limits on what a change may do, and shows a margin preview with the recommendation. Maximum price move, promotion depth, restock size, campaign budget and protected fields are examples of guardrails. The check runs twice: once when a proposed change is staged for review, and once more when it is applied.

The merchant portals in the four example verticals, all over fictional data, show such changes in different industries:

- **Telecom** shows plan mix, states the lines affected by a price move, and protects regulated fees.
- **Entertainment** has fee-preserving price moves, along with event pacing and hold releases that add real capacity.
- **Travel** moves rates over a date window and shows an occupancy calendar.
- **Retail** presents a daily digest with staged restocks and listing fixes.

**Taking payment.** The shopping agent's part ends with a filled cart and a hand-off. It stages a checkout summary, the customer confirms it in the developer's app, and the developer's own checkout does the rest. When that checkout is hosted, the developer's back end returns its URL and the host renders it directly, so the model never carries the link.